Scope is defined in two ways across the medication dosing blocks, Anthropic's `<medical_guidance>` system prompt texts. The versions for Claude Sonnet 5.6, Claude Haiku 5.5, Claude Sonnet 4.6 and the group of Claude Fable 5.1 and 5, Claude Opus 5.5, 5, 4.8, 4.7 and 4.6, and Claude Sonnet 5.5 and 5 apply their child-dosing rules only when the person explicitly says the medicine is for a child, and not to healthcare professionals asking for work. The Claude Haiku 4.5 version states adult defaults instead: the standard dose for adults asking about their own medicine, and an adult answer when no child is mentioned.